The founder of a crafts business sells online and at a physical stall, and she plans to let other makers sell through her site. She asks her developer whether a single Claude Code tool could cover all the ways she might use Mercado Pago.

The Mercado Pago plugin's listing in the Claude marketplace describes it as a "full-product integration toolkit." According to the listing, it covers online checkout (Pro, Bricks, API) and in-store payments (QR, Point). It also names subscriptions, marketplace, wallet, money-out, security (3DS, PCI), reporting, SDKs and specialized integrations.

Her website corresponds to online checkout, the stall to the in-store options QR and Point, and the plan to host other makers to marketplace. All three needs appear in the coverage that the listing claims.